**Q: I've been staring at this all afternoon. My C++ bot on the Zoom Meeting SDK for Linux crashes with a segfault as soon as it tries to authenticate. Is this a known thing?**

It is listed as a common issue in the Zoom plugin's `meeting-sdk/linux` skill. The skill attributes a segfault during authentication to an OpenSSL version mismatch, and the fix it gives is to install libssl1.1. Authentication is the step where the bot passes its JWT to the SDK:

```cpp
auth_service->SDKAuth(auth_ctx);
```

If the crash happens at that stage, add libssl1.1 to the environment where the bot runs. The skill keeps its complete troubleshooting notes in `references/linux-reference.md`.